**Q: If Claude leaves uncertain dates out of the body of an AI impact assessment for non-lawyers, where do they end up?**

They go in a confirm-list at the end of the document. For users whose role is Non-lawyer, the `aia-generation` skill in Anthropic's claude-for-legal `ai-governance-legal` plugin collects the uncertain assertions in a final section titled:

> **Things I'm not certain about — ask your attorney to confirm before relying on this:**

Each item in the list gives three things: what Claude said, what it is uncertain about, and why that matters to the assessment. The skill's stated purpose is to keep a non-lawyer reader from mistaking a flagged best guess for a checked fact.